**One of our Claude projects has 12 live tags and 4 tags from archived keys. The archived ones don't use up slots, do they? I want to add two more.**

They do use slots. In the beta project tags feature of the Claude Admin API, a project can hold at most 16 tags after a request, and tags whose tag key is archived are counted. Your project is already at 16, so remove two tags to make room for the two new ones.

Three other limits apply. An organization can have 64 active tag keys. One tag key's list can have 250,000 active values. A single request to set tags can name up to 64 tag keys, and removals count toward that 64.